# The terminal and Claude Code: who decides what

Claude Code runs inside a terminal application, and some behavior that appears to belong to Claude Code starts in the terminal. Keys and colors both illustrate the division.

## Keys

The terminal decides which code a key press sends, and Claude Code decides what the code means. The control character `^H` is ambiguous, because one terminal may send it for plain Backspace and another for Ctrl+Backspace. Claude Code resolves it by platform. On macOS and Linux, `^H` counts as plain Backspace. On Windows, it counts as Ctrl+Backspace and removes the previous word, unless `TERM_PROGRAM` is `mintty` or `TERM` is `cygwin`.

When that reading does not match the terminal, the environment variable `CLAUDE_CODE_BS_AS_CTRL_BACKSPACE` corrects it. A Windows user who loses a whole word with every Backspace has a terminal that sends `^H` for the plain key. Setting the variable to `0` makes Backspace and Ctrl+H each erase one character. A macOS or Linux user whose terminal sends `^H` for Ctrl+Backspace sees only one character vanish, and should set the variable to `1`.

## Colors

The terminal application owns its color scheme, and Claude Code does not control it. What Claude Code offers is its own theme, chosen through the `/theme` command or the theme picker inside `/config`, which you match to the terminal.

The auto option automates that match by detecting a light or dark terminal background. If the terminal changes with the operating system's appearance, the Claude Code theme changes along with it.